An epidemiologist asked an AI for a statistical result and received a confident number with no indication of how it was reached. He ended up redoing the analysis by hand. AI Fluency for Scientists, a Claude Academy course in beta, targets this problem as one of its three stated learning outcomes: asking for answers that can be checked, with the code, assumptions and sources shown. With those in view, he has something to verify. The course lists two further abilities for learners who finish it. One is getting help analyzing sensitive data without sharing the data. The other is handing off a whole workflow and testing whether the result can be trusted. Most lessons teach through hands-on exercises in Claude.